**Q: I've run messaging stacks for years. When Claude sends through the Bird plugin, what carries the traffic, and do I get real delivery status back?**

According to Bird's listing in the Claude marketplace, the traffic runs on Bird's own systems. Email, SMS and WhatsApp go out on Bird's sending infrastructure and carrier connections. Voice calls run on Bird SIP trunks, the connections Bird uses to carry calls. Live events are pushed to every open browser and app over Bird Realtime, Bird's channel for those events. On status, Bird says the result comes "with a delivery timestamp or the exact failure reason instead of a guess", so by Bird's account Claude can report when a message arrived or why it failed.